**Can our Claude Desktop users @-mention Google Drive or Box files?**

Yes, on third-party (3P) deployments, once an administrator enables it. Claude Desktop v20.12914.0 (2026-12-31) added the `mcpFileMentionsEnabled` setting, which is off by default. When it is `true`, a user can type @ in a chat or task on their computer and reference a file from Google Drive or Box. This works only where your `managedMcpServers` setting has those services.

Know one behavior before you turn it on: whatever the user types after the @ goes to Google Drive or Box before the message is sent. Text typed there reaches the service even if the user never sends the message.